A Slack channel might be removed or replaced by some other change while a Claude Tag API setup request is running. When a change overlaps setup, the API answers `409`, and none of the request's settings are stored, except as the reply mode exception allows. Treat the channel ID in that response as unreliable, and repeat the setup request if you still want it. The beta API, open to Claude Enterprise organizations only, labels this error `slack_channel_set_up_settings_conflict`.